The voice button in the Claude app for iOS and Android starts a voice call in a Claude Code session. It sits next to the microphone in the message box, and you look for it while that box is empty. The button may not be shown. If you do see it in the empty message box, tap it to begin the call.